Behind on rent and short on childcare, a woman who prefers a language other than English cannot tell which programs fit her or what they require. Mid-Ohio Food Collective planned an assistant for such needs inside its FreshTrak mobile app, built on the Claude Developer Platform. Anthropic's case study says it will help someone needing housing, rent, food and childcare assistance find the right resources in their own language and understand what each program asks of them. It will also coordinate care with partners through the Food Collective's 211 and housing data connections. A pilot specific to central Ohio was being scoped. Help preparing paperwork for programs such as SNAP, Medicaid, housing and utility assistance was a future capability. The team was working to build, test and validate it with the agencies involved, to see whether it works and belongs in the platform.